Customers of an online tutoring app complain that answers sometimes fail during the evening rush. Kofi, the on-call developer, suspects that the app sends more traffic to the Claude API than it is allowed to, but his error logs are patchy and he can't confirm it.

The Usage page in the Claude Console, at platform.claude.com/usage, includes a Rate-Limited Requests feature for this check. It lets users review requests that were blocked because they hit rate limits. Kofi opens the page and reviews the blocked requests to learn whether rate limits explain the failures that students report. If they do, the rate limit use section on the same page compares tokens per minute with the limits for each model. The Usage page is visible to users with the Developer, Billing, or Admin role.